An administrator who wants OpenTelemetry traces from Claude Desktop on 3P (third-party deployments) to reach the organization's collector needs two managed-configuration keys. First, `otlpEndpoint` must be set, because the trace switch has no effect without it. Second, the boolean shown in the app as "Export traces" must be turned on. That switch is the key `otlpTracesEnabled`, supported from version 1.22209.0 onward.